**Q: Five-dollar cap on a Claude Managed Agents session: is `"amount": "5"` correct? And do workflow runs need a separate limit?**

That value is wrong. The `amount` string is in cents, so $5 is written "500", and "2500" means $25.00. As for runs, the session's spending cap in Claude Managed Agents (beta) already includes workflow runs. Set it when creating the session. In Python, with `agent` and `env` created earlier:

```python
session = client.beta.sessions.create(
    agent=agent.id,
    environment_id=env.id,
    async_tools={"type": "enabled"},
    budget={"type": "limit", "max_list_cost": {"amount": "500", "currency": "USD"}},  # $5
)
```

A $25.00 cap uses the same form: `budget={"type": "limit", "max_list_cost": {"amount": "2500", "currency": "USD"}}`.